# Troubleshooting: Does a Planned Submission Break the Official MCP Registry's Rules?

The official MCP Registry, currently in preview, lists community-developed Model Context Protocol (MCP) servers. Its Terms of Service set prohibitions for MCP developers, and use of the Registry may be monitored to ensure quality and verify compliance.

**"My server contains malware, but it is a demonstration for security research."**
The submission is prohibited. Sharing malicious or harmful content is barred even in good faith or for research purposes. Acting with intent to introduce viruses, worms, defects, Trojan horses or anything else destructive is also barred, as is interfering with or disrupting the Registry or its associated servers and networks.

**"I want to list my server under several names so that more people find it."**
Repeatedly posting the same or similar servers under different names is a listed example of submitting data intended to confuse or mislead. Spam, off-topic marketing content and listings that falsely imply a third party's affiliation or endorsement belong to the same category. Promoting or facilitating unlawful online gambling, or disruptive commercial messages or advertisements, is prohibited too.

**"I want my description to attack another developer."**
Developers agree not to defame, abuse, harass, stalk or threaten others.

**"A failure of the Registry could injure someone in my setup."**
That use is not allowed. The Registry is off limits for activities where its use or failure could result in death, personal injury or environmental damage. Processing or storing data subject to the International Traffic in Arms Regulations, maintained by the U.S. Department of State, is likewise prohibited.

**"My contact details have changed."**
Identification or contact information that you were asked to give must remain accurate and up to date, so report the change promptly.